**How to word a request to `/claude-api latency-optimize`**

The text after this claude-api skill subcommand is taken as your request, and its wording also settles what may be edited. The aim is less time per completed task in your Claude API application: a shorter wait you can trust, or a direct answer, rather than a document about latency.

**1. Say what you want.** Four kinds of text work: a path, a change to try, a target or a question.

```
/claude-api latency-optimize src/support_bot
/claude-api latency-optimize try caching on the triage call
/claude-api latency-optimize get replies under 4 seconds
/claude-api latency-optimize why is the export step slow?
```

A latency request written in plain words is handled the same way.

**2. Ask for changes if you want edits.** "Make it faster", "find what you can" or a named idea is already a yes to editing the working tree. Expect uncommitted edits, made singly or as individual patches, so that you can revert any one of them alone. Treat each as a proposal until it has been measured.

**3. Approve spending and committing separately.** Your request for changes covers neither, and each needs its own yes.

**4. Mention it if you are leaving.** With you away, the application's files stay as they were. Changes are built and timed in a copy of the project inside a temporary directory that the session can already write to, not on a new branch.

**5. Collect the patches when you return.** After unattended work, every change arrives as a patch file, the timing code among them.